The skill-creator skill, part of Anthropic's claude-plugins-official repository, gives a definite meaning to a blank comment in `feedback.json`, the file of user reviews of test runs. An empty `feedback` string means the user thought that output was fine. Claude is told to direct its improvements at the test cases where the user had specific complaints. In this pair, the first run calls for work and the second does not:

```json
{"run_id": "eval-0-with_skill", "feedback": "the chart is missing axis labels", "timestamp": "..."},
{"run_id": "eval-1-with_skill", "feedback": "", "timestamp": "..."}
```